A coffee roaster who pays overseas growers has a chart of one currency's past moves, but the line alone tells him little. He wants to read that history next to what policy and commodities were doing.

The `/currency-context` command in the FXMacroData plugin for Claude is described as researching currency history alongside policy, curves, positioning and commodity context. It suits the roaster because it treats the history and its surroundings together, and commodity context is one of the four things placed beside the currency's record. With the plugin added from the Claude marketplace, the slash command he uses is:

```
/currency-context
```

FXMacroData has a separate command, `/pair-brief`, for a macro view of an FX pair, so `/currency-context` is the one to pick when currency history is the starting point.